Getting from a technical founder's spoken answers to a Claude Managed Agents (CMA) configuration that can actually be launched takes two pieces of knowledge: what can be configured, and how a brief back-and-forth conversation selects among those options. In the launch-your-agent skill (GitHub repository anthropics/launch-your-agent), the first is covered by `cma-primitives.md`, the inventory of configurable items. The second, the path from a short, iterative interview to a concrete setup, is described in its companion reference file, `interview.md`.